**Create and mark the user profile: when the step applies**

Creating and marking a user profile is the fix for an empty Enterprise Frontier Safeguards (EFS) status under two conditions: the customer has no mark, and your platform found the customer eligible. A mark records that eligibility on the customer's profile. If you haven't found the customer eligible, skip the step. Never apply a mark to a user profile that represents your whole application.